`workspace_role` is the body parameter of Update Service Account Workspace Member, the beta Claude API endpoint that changes a service account's role in a workspace. Its type is `BetaNoBillingWorkspaceRole`, and its value is the new role for the service account in that workspace. The new role replaces the current one. A body that sets the admin role looks like this:

```json
{
  "workspace_role": "workspace_admin"
}
```